# Design note: a program status panel for end customers

**Goal.** Our admin dashboard should show which Anthropic programs apply to each end customer. On Claude Platform, each customer has a user profile, which lets Anthropic tell that customer's traffic apart from everyone else's.

**Data.** We retrieve the user profile and read `programs` (`Programs` in the C# and Go SDKs). There is one key per program, for example `cyber` and `efs`, which stands for Enterprise Frontier Safeguards. C# and Go spell these `Cyber` and `Efs`. All keys are present on all profiles, so the presence of a key tells us nothing and we look at its value.

**Mapping.** A value is `null` or an object with a `status`. This Python function takes the `programs` field as parsed JSON:

```python
def label(programs: dict, key: str) -> str:
    value = programs[key]
    if value is None:
        return "No status reported"
    if value["status"] == "active":
        return "Applies"
    return value["status"]  # "pending" or "rejected"
```

We show `null` as "No status reported" because it means Anthropic has nothing to report for that program, which differs from `rejected`. When Anthropic hasn't enabled programs for our organization, every key is `null`.

**Left out: a "linked" badge.** Customers link their profile to their Anthropic organization in the Verification Portal, but the profile carries no field for that state. The panel points customers to **Linked accounts** in the portal, where they can see the linked profile.

**Handled separately: zero data retention (ZDR).** ZDR has its own conditions and status field. For a customer who applied for it, we check that their data retention exemption is `active` before giving them ZDR.